Noah is a junior designer who has been asked for his first spec. He has collected the team's Slack exports, notes and screenshots in one folder and pointed Claude Cowork at it, but he isn't sure what to type beyond "write this up".

Claude Academy gives an example prompt for this situation, which he can copy into Claude as it stands:

```
Assemble everything in this folder into a single design spec. Structure it as problem, goals, constraints, proposed solution, open questions, and out of scope. Quote the source for any decision already made and flag anything contradictory.
```

The prompt asks for one document in six named sections, with existing decisions quoted and conflicts marked. It works with or without the Design plugin, and Claude writes the assembled spec back to Noah's folder.